**Recognizing a four-key Claude Desktop configuration**

Picture a Claude Desktop on third-party (3P) configuration that sets `autoUpdaterEnforcementHours` to `24` and `isDesktopExtensionSignatureRequired` to `true`. It also puts the organization's UUID in `deploymentOrganizationUuid` and points `otlpEndpoint` at the organization's collector. Those four settings make up the Standard security profile, the example key set recommended for most enterprise deployments. Inference-provider keys are not among the four, so an administrator still has to supply the ones for their cloud.